Intuit Accountant Suite is a connector listed in the Claude marketplace. It is built for accounting and bookkeeping firms, and it works on the QuickBooks books that those firms keep for their clients. Once it is added to Claude, a firm can do four kinds of work on client books from a conversation: categorize transactions, reconcile accounts, close the books and produce reports.